**Q: When the roadmap-update skill talks about dependencies, it just means waiting on other teams, doesn't it?**

That is only one of five categories. The roadmap-update skill in the Product Management plugin (GitHub repository anthropics/knowledge-work-plugins) says to look for all of these:

1. **Technical**: Feature B requires infrastructure work from Feature A.
2. **Team**: a feature requires work from another team, such as design, platform or data.
3. **External**: the item is waiting on a vendor, partner or third-party integration.
4. **Knowledge**: research or investigation results are needed before work can start.
5. **Sequential**: Feature A must ship before Feature B starts, because of shared code or user flow.

A feature held up by unfinished research, for example, has a knowledge dependency.